The beta header value `ce-project-tags-2026-10-09` belongs on every request to the Claude Enterprise project tag endpoints, because project tags are in beta. Whether you add it yourself depends on your client. The SDK and the `ant` CLI include it automatically. If you rely on either of them, you need its latest version.